**Worked example: a system prompt for a news comparison assistant on Claude Fable 5.1**

A developer's chat assistant compares news coverage using a custom tool named `search_news`. After the move from Claude Fable 5 to Claude Fable 5.1, some summaries repeat article wording with no quotation marks. This is a known difference: Claude Fable 5.1 is more likely than Claude Fable 5 to reproduce passages unmarked when summarizing.

The developer adds one full example to the system prompt, with three parts: request, response and rationale.

```text
<example>
<user>compare how the Riverton Ledger and the Coast Dispatch covered the Harbor Bridge closure</user>
<response>
[search_news: Harbor Bridge closure Riverton Ledger]
[search_news: Harbor Bridge closure Coast Dispatch]
Both outlets report that cracked welds closed the bridge. The Ledger treats it as a local-economy story. The Dispatch frames it as a funding failure and calls the closure "entirely foreseeable."
</response>
<rationale>CORRECT: Each outlet's reporting is given in indirect speech. One short phrase is marked as a quotation; every other claim is reworded.</rationale>
</example>
```

The bracketed lines carry the developer's real tool name. A template that says `[web_search: ...]` should be changed this way, so Claude Fable 5.1 reads the lines as templated tool output and not as literal text to emit.

The old prompt also banned bullets, a rule written when earlier models overused bullets and bold. Claude Fable 5.1 already uses less bold and reaches for headers, lists and quotation marks less readily, so the ban is replaced with a conditional rule: lists when asked or when content is multifaceted, and plain prose for conversational, personal or emotional exchanges or when the person wants minimal formatting.